**The `auth` object of a bearer credential**

The `auth` object describes how a Claude Tag Bundle credential authenticates to an outside service. The `bearer` type sends fixed headers, each replacing a header of the same name that the session sent. In the example response of Update Bundle Credential, a beta Claude API endpoint, a bearer credential's `auth` looks like this:

```json
{"headers": [{"name": "Authorization"}], "type": "bearer"}
```

Each entry in `headers` has a `name` only, and the secret value is not shown.